**Q: Command to start a new MCP server project on Cloudflare Workers?**

The Cloudflare Workers reference in the `build-mcp-server` skill (part of Anthropic's mcp-server-dev plugin) bootstraps the project from Cloudflare's `remote-mcp-authless` template:

```bash
npm create cloudflare@latest -- my-mcp-server \
  --template=cloudflare/ai/demos/remote-mcp-authless
cd my-mcp-server
```

Here `my-mcp-server` is a sample project name. The command pulls down a minimal template that already lists the right dependencies, `agents` and `zod`, and includes a working `wrangler.jsonc` configuration file. The template comes with a calculator example in `src/index.ts`, which you then replace with your own tools.